If the project you're moving to `claude-opus-5-6` does agentic work and runs today on an Opus model from Claude Opus 4.1 through Claude Opus 4.8 (4.1, 4.5, 4.6, 4.7 or 4.8), there is a beta feature worth trying as part of the switch. That feature is task budgets. Keep its beta status in mind when you add it to Messages API code for Claude Opus 5.6.